**Why do Claude C# examples call `.Select(b => b.Value)` before `OfType`? Looks redundant.**

It does necessary work. The Anthropic C# SDK fills `response.Content` with `ContentBlock` items, and each is a union wrapper: a container holding one of several block variants. The wrapper itself is not a `TextBlock` or a `ThinkingBlock`. `.Value` unwraps it to the variant object, and only then does `OfType<T>` have concrete types to filter on.

```csharp
foreach (var text in response.Content.Select(b => b.Value).OfType<TextBlock>())
{
    Console.WriteLine(text.Text);
}
```

For Claude's thinking, keep the same unwrapping step and change the filter:

```csharp
var thinking = response.Content.Select(b => b.Value).OfType<ThinkingBlock>();
```